Memorable cases and common cases are rarely the same list. A developer recalling how their Claude application gets used will tend to name the requests that stood out to them, while the frequent ones go underrepresented. Five to ten examples gathered this way still help start an eval, but a set made only of them would not mirror typical usage. In `/claude-api build-eval`, these are the hand-written examples, and their role is limited to seeding the input set.